Seeing what a single API key used with a single model on a single day takes four choices in the Claude Console: the Workspace, the model, the month narrowed to that day, and the key. For a wider view, "All Workspaces", "All Models", a whole month, and all keys are available instead. The chart and statistics follow whichever combination is picked. These selectors are on the Usage page at platform.claude.com/usage, visible to the Developer, Billing, and Admin roles.